The `speed` parameter turns on fast mode for Claude Fable 5.2 in Messages API requests on the Claude API:

```text
speed: "fast"
```

No beta header has to accompany it. Claude Opus 5 is different, since its fast mode is a research preview that uses the `fast-mode-2026-02-01` header. Leaving that header on a `claude-fable-5-2` request does no harm, and the request continues to work. Claude Mythos 5.2 supports header-free fast mode in Messages API requests too.